One P&L summary left out expenses, leading a skill to conclude zero expenses and a 100% gross margin, while USD 984,591 of expenses sat in the rows below it. Several connectors return summaries that disagree with their underlying rows in this way. So whenever a payload offers both, a skill should add up the rows rather than trust the summary. Anthropic's Small Business plugin gives this instruction in `small-business/shared/absent-is-not-zero.md`.